**Q: We maintain a Tier 1 MCP SDK. What are we required to change in code when the spec deprecates something, and when?**

SEP-2596 (Final, created 2026-04-17) sets the trigger as the release, as Current, of the Model Context Protocol revision in which the feature becomes Deprecated. After that, a Tier 1 SDK (per the tiering system in SEP-1730) MUST mark the corresponding API surface deprecated in its next release, using the language's native mechanism. Examples:

- Java: `@Deprecated`
- .NET: `[Obsolete]`
- TypeScript: `@deprecated` JSDoc
- Go: the `Deprecated:` doc convention

Where the mechanism permits, the marker references the deprecation SEP and the earliest removal date. Marking is a MUST, while emitting a runtime warning is a separate SHOULD.